On closing, the matter-close skill of the litigation-legal plugin in Anthropic's claude-for-legal repository updates the matter's row in `_log.yaml`, the matter log, with these fields:

```yaml
status: closed
closed: [YYYY-MM-DD]
outcome: [resolution-type]
final_cost: [dollar amount]
last_updated: [today]   # close is the last touch; record it
```

All existing fields are retained and the row is never deleted. The matter's folder under `matters/[slug]/` also stays in place, and `/portfolio-status` filters the closed matter out of active rollups.